**Syncing, listing and deleting calendar services for Zoom Rooms**

Starting a calendar service sync for Zoom Rooms falls under the `update` action, with this granular OAuth scope for the endpoint Start calendar service sync process:

```text
zoom_rooms:update:calendar_service:admin
```

Deleting a service maps to `zoom_rooms:delete:calendar_service:admin`, and listing services maps to `zoom_rooms:read:list_calendar_services:admin`. No `:master` variant appears for these three or for any other Zoom Rooms Calendar endpoint. The scopes are listed in `granular-scopes.md`, the OAuth reference of the Zoom plugin in Anthropic's knowledge-work-plugins GitHub repository.